Negotiations in a freight-quote agent run for hundreds of turns. The home-made fix writes a digest in the background, overwrites the old turns with it and keeps the newest exchanges. On a model with preserved thinking, the API checks that the conversation before a replayed thinking block is unchanged, and that overwrite is an edit.

On-demand compaction (beta `compact-2026-09-04`) is the append-only form of both patterns, background and keep-tail compaction. The agent resends the messages of an earlier request with `"compaction": {"type": "summarize"}`, and the server summarizes them into a signed `compaction` block. That block replaces exactly those messages, and thinking in the kept turns stays valid.

This form exists on the Claude API, Claude Platform on AWS, Google Cloud Vertex AI, Microsoft Foundry and Claude in Amazon Bedrock (`bedrock-mantle`). Models differ by platform: Claude Fable 5.2, Claude Mythos 5.2 and Claude Mythos 5.1 are not listed on Amazon Bedrock.